**Q: Which times does the supplier escape chain in Claude for Manufacturing log, and where do I find each one?**

The supplier-escape-to-alternate-source chain in Anthropic's Claude for Manufacturing plugin records three timestamps, each written by a different member skill:

| Stamp | Written by | When | Where |
|---|---|---|---|
| `escape_detected_at` | `ncr-writeup` | Containment first places parts at or past a customer | `ncr.md` |
| `determination_made_at` | `root-cause-capa` | The supplier-caused flag is raised | `supplier-caused-flag.md` |
| `rfq_issued_at` | `supplier-quote-request` | The package goes out | Its own sourcing record |

The package is the request for quote (RFQ) for an alternate source. Together the three stamps divide the chain's headline metric, time from escape to alternate-source RFQ issued, into two segments.